Omar is about to build a feature that summarizes maintenance logs for a fleet of delivery vans. So far he has judged Claude models by pasting in one log and seeing which answer "felt" better.

Before he writes production code against the Claude API, he should set up a simple evaluation. An evaluation is a set of example inputs that are run through each model and scored against what good output means for the use case. Nothing fancy is required: 20 or 30 representative examples from the actual workload are enough to start.

For Omar, that means collecting about 25 real logs and deciding what a good summary must contain. He then scores each model's output against that standard, beginning with Claude Haiku 4.5 (`claude-haiku-4-5`) and moving to Claude Sonnet 5 or Claude Opus 5 only if needed.